Elena set up an API key for her warehouse inventory MCP server and entered it in Claude Code. While testing from a script, she sent a request with a made-up key and got real stock data back. She had assumed Claude was validating the key.

Claude sends the secret, whether an API key or an OAuth access token, with every request to an MCP server, but it doesn't check it. The MCP server must check it on every request and refuse any request that fails.

For an API key, Elena's code reads the key from a request header and compares it with the copy she stored. For OAuth, the code would check that the identity provider, the service managing user accounts, issued the access token for this MCP server. The MCP Python SDK's authorization guide shows where that OAuth check goes.